Years ago, the founder of a knitting-pattern generator wrote a small script that produces encryption keys and saves them on a server in the office. Now that the product runs on Claude, he would like Anthropic to encrypt stored data with one of those keys.

Customer-managed encryption keys (CMEK) let Anthropic encrypt certain data at rest with a key the customer controls, but the key has to live in one of three services:

- AWS KMS
- Google Cloud KMS
- Azure Key Vault

He picks one and creates the key in his own instance of that service. The Claude product narrows the choice: Claude Platform and Claude Enterprise work with all three, Claude Platform on AWS uses AWS KMS, and Claude Models on Google Cloud (Anthropic managed) uses Google Cloud KMS. An eligible organization gets CMEK turned on by its Anthropic account team.